Fatima builds websites for local shops and often asks Claude Code to commit her work from PowerShell. One project folder holds a file of passwords next to the source code, and she asks whether Claude gets any guidance about such files when it makes a commit.

It does. Claude Code 2.1.327 improved commits on newer models and in PowerShell: Claude is now told not to commit files that likely contain secrets. Her PowerShell commits fall within what the release covers.

The change takes the form of an instruction given to Claude, and it concerns files likely to hold secrets. Fatima can still look over the files in each commit to confirm that the password file was left out.